**List Memory Versions (Amazon Bedrock, beta)**

List Memory Versions is an endpoint in the beta Claude API reference for Amazon Bedrock. It uses the GET method and lists the memory versions under one memory store:

```
GET /anthropic/v1/memory_stores/{memory_store_id}/memory_versions
```

The path carries one placeholder, `{memory_store_id}`, which stands for the ID of the memory store. It ends at `memory_versions`, with no version ID after it. That ending separates this call from Retrieve a Memory Version and Redact a Memory Version, whose paths both go on to include a `{memory_version_id}`.